An immediate response, a default `limit` of 1000 and a `page` query parameter describe how Claude Managed Agents lists a session's events. The server does not hold the request open to wait for new activity, because there is no long-poll behavior here, only a plain paginated GET. A script that checks on a session from time to time gets this behavior from the polling endpoint, `GET /v1/sessions/{id}/events`.